**Q: commerce-builder slash commands: which ones exist?**

The commerce-builder plugin for Claude Code, part of Anthropic's anthropics/commerce-agents repository, has four commands:

- `/scaffold-commerce-agent` scaffolds a shopping agent, a merchant agent, or both.
- `/add-commerce-flow <flow>` adds one shopping or merchant flow to an existing agent.
- `/author-commerce-evals` builds the eval suite.
- `/review-commerce-agent` compares an agent you already run with the reference and converts the parts you choose.

Each one can be typed, and each also loads when a conversation matches its description.